**Checking a Bedrock deployment before relying on resumption**

A team that calls Claude on Amazon Bedrock (bedrock-runtime) and wants cut-off turns continued must use InvokeModel, because Converse doesn't support it. Bedrock deployments in AWS GovCloud can't continue turns this way at all. The other places that offer the capability are Microsoft Foundry, Claude Models on Google Cloud in its Google managed and Anthropic managed forms, Claude Platform on AWS, and the Claude API. On every one of them, and on Bedrock, the feature is Resumable Messages and it is in beta.